The deal is finished, and a partner wants it off her working list without losing the file. In Anthropic's claude-for-legal product-legal plugin, where each engagement is a matter folder named by a short slug, the matter-workspace skill archives it:

```
/product-legal:matter-workspace close acme-msa-2026
```

Claude is told to confirm that `matters/<slug>/` exists, append a "Closed" entry with today's date to `matters/<slug>/history.md`, and move `matters/<slug>/` to `matters/_archived/<slug>/`. One more step applies only if the closed matter was the active one: the `Active matter:` line in the practice-level CLAUDE.md is set to `none — practice-level context only`. If another matter was active, that step is skipped. The skill has Claude show what changed and confirm before writing. The folder is moved and never deleted, so the closed matter remains readable.